`generated_files` and `artifacts` are arrays on a chat's messages in the Claude Compliance API, and they confirm an ID after a generated-file or artifact 404. Fetch the originating chat with Get chat messages and follow the first case that matches. A populated `deleted_at`, or a `claude_chat_deleted` activity naming the chat, means that the content is gone, so remove the ID from your queue. A 404 on the lookup is handled as a chat-not-found error. For a chat that isn't deleted, check the arrays; a file no longer listed might have been deleted on its own.